Every new hire on Amara's team receives a wiki page of shell lines to paste into a profile, so that Claude Code's reporting options match the team's preferences. People mistype them or lose them when they change shells.

Amara can retire the pasted lines, because all of the Claude Code environment variables that control telemetry, error reporting, feedback and surveys can be checked into `settings.json`. That includes:

- `DISABLE_TELEMETRY=1` for usage metrics
- `DISABLE_ERROR_REPORTING=1` for error reports
- `DISABLE_FEEDBACK_COMMAND=1` for `/feedback` reports
- `CLAUDE_CODE_DISABLE_FEEDBACK_SURVEY=1` for session quality surveys
- `CLAUDE_CODE_DISABLE_NONESSENTIAL_TRAFFIC` for all non-essential traffic at once

She should decide deliberately about `DISABLE_TELEMETRY` and `CLAUDE_CODE_DISABLE_NONESSENTIAL_TRAFFIC`, since either one disables feature-flag evaluation and can make Remote Control unavailable. The WebFetch domain safety check is controlled by a setting instead, `skipWebFetchPreflight: true`.